If only one of the two finish-the-task additions fits in a system prompt, pick the one that preserves most of the benefit: the block beginning "You are operating autonomously." When length is no obstacle, pair it with the block headed "# Delivering work", since the recommendation is to use both together. The pair counters a Claude Fable 5.1 behavior on complex asynchronous workloads, where the model sometimes ends its turn while requested work remains undone.